Eight tasks out of 79 held three quarters of the cost when Anthropic ran Claude Haiku 5.5 through Claude Managed Agents on October 7, 2026. They were the long-context tasks. At the request level, 87 requests, roughly 5% of the total, carried 73% of the token cost because their prompts exceeded 100,000 tokens. Costs were computed request by request, so only prompts beyond that length paid the higher rates, which Claude Haiku 5.5 charges under long context pricing.